# How to convert retriever output into finely citable search results

A retrieval step often yields whole pages, and passing each page as one string makes Claude's citations far longer than a reader needs. Supported models such as `claude-opus-5-6` cite complete text blocks and never a substring of one. The remedy lies in how you build the `search_result` block for the Claude Messages API: break the text into small, focused blocks.

**Step 1: split before sending.** The `content` array accepts many text blocks under a single `source` and `title`. This Python SDK helper creates one block per paragraph:

```python
from anthropic.types import SearchResultBlockParam, TextBlockParam

def to_search_result(source, title, page_text):
    paragraphs = [p for p in page_text.split("\n\n") if p.strip()]
    return SearchResultBlockParam(
        type="search_result",
        source=source,
        title=title,
        content=[TextBlockParam(type="text", text=p) for p in paragraphs],
        citations={"enabled": True},
    )
```

An API guide with paragraphs on authentication, rate limits and error handling becomes three blocks, at positions 0, 1 and 2.

**Step 2: keep the paragraph list.** Each `search_result_location` citation reports `start_block_index`, counted from 0 and inclusive, and `end_block_index`, which is exclusive. That matches Python slicing, so `paragraphs[start:end]` yields the cited blocks. Values of 1 and 2 select just the rate limits paragraph, and `cited_text` contains exactly that text.

**Step 3: identify passages by the right fields.** Two citations of the same guide carry identical `source`, `title` and `search_result_index` values, even when one covers authentication and the other covers errors. Treating those three fields as a unique key would merge different passages. Include the block indices, or compare `cited_text`.